**Does Anthropic charge Japanese consumption tax, and at what rate?**

*I run a small design studio in Osaka and we use Anthropic's services. A colleague mentioned a new tax. Is that real, and how much is it?*

It is real. Effective April 1, 2026, Anthropic levies Japanese consumption tax, abbreviated JCT, on services that it provides to Japanese customers. The rate is 10%. Anthropic charges JCT as a separate tax, in accordance with Japanese consumption tax law. A studio in Osaka that buys Anthropic services as a Japanese customer therefore pays 10% JCT on those services from April 1, 2026.